Before swapping one Claude model for another, a developer has a smaller adjustment to try, and it often works better than the swap. The balance between intelligence on one side and speed and cost on the other can be shifted while the model stays the same. Each shift should follow evaluation results, starting from the level recommended for that model. This control is the effort parameter, and it is available on several Claude models, so support should be confirmed for the one in use.